**When Claude Code uses a `global.` inference profile on Amazon Bedrock**

A `global.` inference profile can still receive Claude Code requests on the Amazon Bedrock Invoke API, even though Claude Code can keep an older model under a regional prefix. Examples include:

* You or your settings select a later model version by its Anthropic model ID.
* The account lists Opus 5.5 and 5.6, or Sonnet 4.5 and 5.6, only under `global.`.
* The startup model checks time out and the prefix isn't an EU or Asia Pacific one.

Pinning a model ID controls the prefix in terminal sessions.